Lucía, a front-end lead, already keeps rules in her Claude Code settings files about which sites and folders Claude may touch. After turning on Bash sandboxing, which limits where Claude's shell commands can write and which hosts they can reach, she wonders whether those rules mean anything for the sandboxed commands.

Claude Code can apply three kinds of permission rules from settings files to sandboxed commands. For domains, it can use `WebFetch(domain:host)` allow and deny rules. For write paths, it can use `Edit(path)` allow and deny rules. For read paths, only `Read(path)` deny rules are on the list.

She may have created some domain rules without typing them: choosing **Yes, and don't ask again** on a network prompt adds a `WebFetch(domain:host)` allow rule. Before she puts a wildcard in an `Edit(path)` or `Read(path)` rule, she should check where wildcards work in sandbox paths.